The agent toolset in Claude Managed Agents contains web fetch, the tool that retrieves full content from webpages and PDF documents. Web fetch is on by default once the toolset is added, so there is no extra step to enable it. This differs from the Messages API, where a developer has to add a `web_fetch` tool to the request's `tools`.